A custodian such as Schwab knows accounts and who owns them, but it doesn't know households, while a client review is often prepared for a household. Claude therefore has to identify the household's accounts before anything is read from the custodian, and the read covers the accounts the advisor has confirmed. In Anthropic's Claude for Financial Advisors plugin, the `/pre-meeting` skill sets this order and refers Claude to the plugin's `partials/rules/account-only-systems.md` rule for how to do it.